**Q: I've always kept my Claude tool descriptions to a few words, since the schema already spells out the inputs. Shorter is better, right?**

Anthropic's beta Messages API reference advises the opposite. The `description` field on a custom tool is optional, but the reference says: "Tool descriptions should be as detailed as possible." Its reasoning is that the more information the model has about what the tool is and how to use it, the better it will perform.

The description also doesn't have to avoid overlapping with the schema. Anthropic notes that natural language descriptions can reinforce important aspects of the tool's input JSON schema, the `input_schema` that defines what the tool accepts. Restating a key point about an input in prose is a suggested use of the field.